# How to try Claude from an existing OpenAI integration

An application written against OpenAI's API can test Claude models without a rewrite. The Claude API has offered an OpenAI-compatible endpoint since February 27, 2025.

**1. Change three settings.** In the existing integration, replace the API key, the base URL and the model name. Those are the only edits needed to test a Claude model.

**2. Scope the trial to chat.** The compatibility layer supports core chat completions functionality, so build the test around chat requests.

**3. Note the temperature if you also draft prompts in the Claude Console.** New prompts there start at temperature 1. The Console default changed from 0 to 1 on February 24, 2025, for consistency with the API's default temperature. A prompt saved before the change kept its setting, so check it before comparing results.

**4. Pick an Anthropic SDK if you move on to the Messages API.** Three languages reached a first stable release in spring 2025:

| SDK language | First stable release |
|---|---|
| Java | March 31, 2025 |
| Ruby | May 21, 2025 |
| Go | May 22, 2025 |

The Go SDK had moved from alpha to beta on March 31, 2025, and the Ruby SDK had launched in beta on April 9, 2025.

**5. Plan how Messages API requests will supply images and PDFs.** When a file is reachable at a URL, there is no need to base64-encode it. URL source blocks, added to the Messages API on February 27, 2025, reference images and PDFs directly. A product photo hosted on your website, for example, can be passed by its address.